Something went wrong overnight on the Mac that runs Liam's Claude Code cloud sessions, but the terminal output has scrolled away. He tries `self-hosted-runner doctor` and finds that it has no local logs to tail.

The self-hosted runner executes sessions on your hosts in a self-hosted environment, which is in public beta on Team and Enterprise plans. It logs to stdout and stderr, and `--log-file <path>` mirrors those logs to a file as well. The file is created with `0600` permissions. The flag is unset by default, and `self-hosted-runner doctor` requires it in order to tail logs locally.

```bash
claude self-hosted-runner \
  --environment-secret-file /etc/runner/secret \
  --log-file /var/log/claude-runner.log
```

Liam could set `SELF_HOSTED_RUNNER_LOG_FILE` to the same path instead. Output continues on stdout and stderr either way.